Kwame built a Claude Code slash command that asks for a particular model for its subagent, the helper agent that handles part of a task. At his employer, a game studio, some models are restricted, and he wants to know whether his command actually ran on the model he named.

Claude Code 2.1.223 added a warning for this case. When the requested subagent model is restricted, the parent model, meaning the model of the session that launched the subagent, runs instead, and Claude Code now says so. The warning covers four sources of the request: workflow agents, forked skills, slash commands and resumed background agents. If Kwame sees it after running his command, he knows that the parent model did the work in place of the restricted one.